A newsroom tool on Claude Managed Agents shows article drafts as they are written. The developer appends everything to one string, so the finished draft is displayed twice: once from the fragments and once from the complete message.

Live previews call for the accumulate-and-reconcile pattern, in which the preview is a scratch buffer keyed by `(event_id, index)`:

1. On `event_start`, create an empty entry for the announced `id`.
2. On each `event_delta`, append `delta.content.text` to `(event_id, delta.index)` and render the running text.
3. When the buffered `agent.message` arrives, match it by `id`, discard the accumulated preview, and render the message's content instead.

The third step removes the duplicate. It also repairs gaps, because the server may shed deltas under load, leaving the preview with only the beginning of the text, whereas the buffered `agent.message` still arrives complete.